For a dispute inside an MCP (Model Context Protocol) Working Group or Interest Group, the procedure includes designating a Core Maintainer who has no shared organizational affiliation to settle the matter. The contributor ladder proposal, SEP-2148 (created 2026-01-15), supplies the general escalation matrix, but it leaves the detailed steps for group disputes to its companion, SEP-2149: MCP Group Governance and Charter Template, in §1.5.